**Q: Total beginner here. I keep reading that the Claude Code Action needs my key saved as a "secret" on GitHub. Where do I click to do that?**

A secret is a named value that GitHub Actions stores for your repository, so that a workflow can refer to it by name. The Claude Code Action setup guide gives these steps for adding one:

1. Go to your repository's Settings.
2. Click "Secrets and variables" → "Actions".
3. Click "New repository secret".
4. Enter the name and the value. For an Anthropic API key, the name is `ANTHROPIC_API_KEY` and the value is the key itself.
5. Click "Add secret".

After that, your workflow can read it as `${{ secrets.ANTHROPIC_API_KEY }}`.